Pasting thousands of lap records into the first chat message is how a swim club's coaching app currently feeds its Claude agent. The developer would prefer the data to be waiting as a file from the start.

Claude Managed Agents (beta) allows a session to be created with an uploaded file mounted. In the Anthropic Java SDK, upload with `client.beta().files().upload(...)`, then add a file resource at creation:

```java
var session = client.beta().sessions().create(SessionCreateParams.builder()
    .agent(agent.id())
    .environmentId(environment.id())
    .asyncTools(BetaManagedAgentsSessionAsyncToolsEnabledParams.builder().build())
    .addResource(BetaManagedAgentsFileResourceParams.builder()
        .fileId(file.id())
        .mountPath("/data.csv")
        .build())
    .build());
```

`.fileId(file.id())` says which upload to use, and `.mountPath("/data.csv")` gives the path for the mount. The `agent` must already exist. Agents are persistent, so the club creates one during setup, stores its ID and passes it to each new session instead of creating agents in the request path. `environment.id()` comes from an environment made with `client.beta().environments().create(...)`.